**Q: Can the brief tell me which of my client's private funds is likeliest to ask for cash next?**

It points to a likely candidate. The `/alts-brief` skill in Anthropic's Claude for Financial Advisors plugin gathers cash-flow detail for each alternative investment position: contributions, distributions, subscriptions, redemptions and the remaining unfunded commitment, which is the committed money the fund has not yet called. The skill then has Claude note which fund holds the largest share of the remaining unfunded commitment. Its reasoning is that this fund is the one most likely to generate the next capital call, the fund's request for part of the committed money.